Someone who wants to handle Amazon advertising from within Claude, whether that means setting up ads, managing them or producing reports about them, can find a plugin for this purpose in the Claude marketplace. That plugin is called Amazon Ads by Markifact. Creation, management and reporting are the three activities that its listing names, and all three take place in Claude.